The festival is over, and a theatre's box-office team wants no new bookings chats to start on the setup built for it, though a few patrons are still mid-conversation about refunds. In Claude Managed Agents (beta), that setup is an environment, and ArchiveEnvironment gives this behavior. It turns the environment read-only and stops new sessions from referencing it, while sessions that already exist continue.

```http
POST /v1/environments/{environment_id}/archive
x-api-key: <key>
anthropic-version: 2026-10-21
anthropic-beta: managed-agents-2026-04-01
```

Before sending it, the developer should ask whether the theatre expects to reuse this environment next summer. Archived is the terminal state and no unarchive operation exists. If the festival returns, its new sessions will have to reference a different environment.